**No interpolation between price breaks**

A quote may call for a quantity that the awarded supplier never priced. No in-between figure is calculated from the neighboring price breaks in that situation. The gap is stated openly, and the choice of which break to use goes to the estimator as a question. This is how the supplier-bid contract of Anthropic's claude-for-manufacturing plugin directs the `quote-build` skill when it works on an outside-processing line.